**Is the `exchange` block mandatory? I was told the `assertion` field can only hold something the server trades in for a token.**

It's optional, and `assertion` can carry the final token. With the `oauth_exchange` supplier, a self-hosted Claude Managed Agents server normally trades your callback's assertion at an OAuth token endpoint. If the `exchange` fields (`client_id`, `scope`, `params`, and `auth`) aren't enough for that endpoint, leave `exchange` out:

```yaml
inference:
  credentials:
    supplier: oauth_exchange
    assertion:
      url: "https://app.example.com/assertion"
      auth: { type: bearer_file, token_file: /etc/callback/token }
```

Your callback then gets the access token itself and returns it in the `assertion` field of its reply. The server sends that value to the model gateway.